**`Please set up GitHub on https://claude.ai/code` in older Claude Code versions**

Versions of Claude Code before v2.1.251 closed the repository bundle failure message with this line. That message appeared when a cloud session started from a local repository and the repository's bundle couldn't be built or uploaded. The line was shown even when the check of whether the cloud service could clone from GitHub had failed only transiently, for example on a timeout. In that case the setup advice was of no use, because setting up GitHub can't clear a transient failure.